**The Alpic listing in the Claude marketplace only has analytics tools, right?**

No, analytics accounts for two of its five tools. Alpic is the Claude marketplace listing for managing MCP Servers and MCP Apps hosted on Alpic.ai, and its full set of tools is:

- `deployment-logs`
- `get-analytics`
- `list-projects`
- `list-teams`
- `show-analytics`

The two with analytics in their names are `get-analytics` and `show-analytics`. The remaining three, `deployment-logs`, `list-projects` and `list-teams`, are named for deployment logs, projects and teams. Alpic's own description is also wider than analytics: it covers managing projects and debugging deployments, as well as checking analytics, for any MCP server and MCP App hosted with Alpic.ai.